**Spending tokens on the conclusion, not the raw data**

A batch job can pull hundreds of kilobytes of records when the useful answer is a few lines. Tokens are saved if those records are summed, sorted or filtered before they reach the model's context window. On the Claude API, that happens when Claude Sonnet 5.6 or another supported model writes code that calls the tool, processes the big result sets in a code execution container, and hands back only the aggregate. The feature behind this saving is programmatic tool calling. Using it requires the code execution tool at version `code_execution_20260120` or newer.